Imagine Claude asks to change a line that appears three times in a file, or one that does not appear at all. In both situations, the code handling the Claude API's text editor tool returns an error instead of editing. A replacement happens only when there is exactly one match. The command with this rule is `str_replace`, which receives the file's `path`, the text to find in `old_str` and the substitute in `new_str`.